Claude Design counts toward the same usage limits as the rest of Claude. Its activity draws from one pool shared with your other work, including Claude Code, so there's no separate allowance to track. Claude Design previously had its own weekly allowance, but all of its activity now counts toward your plan's shared limits. Complex projects with large codebases or many iterations consume more usage. If you reach your limits, Claude Design is unavailable until they reset, unless you've enabled usage credits, which let you keep working.